**Claude's answers are good, I just want them faster. Cut the thinking?**

Reach for fast mode here. On Claude Platform, fast mode is the option for getting the same response written sooner, which is what you're describing: you like the output and only want it to arrive earlier.

Thinking is the reasoning Claude does before answering, and changing it addresses other problems. You'd adjust thinking to see how Claude reached a conclusion, to fix shallow answers on hard questions, to stop paying for reasoning that routine requests don't need, or to let users follow a long agent task. When your goal is an unchanged response with less waiting, leave thinking alone and use fast mode.